To match Bash, Claude Code 2.1.261 changed how the word-editing keys behave in its prompt. Punctuation now acts as a word separator, both Alt+F and Alt+D halt at word end, and pressing Ctrl+W removes text back as far as whitespace. Along with this change, the `keybindingFlavor` setting stopped doing anything.